**`throttled` and `retryAfterMs` in `deliveryStatus`**

`throttled` is an optional boolean in the `deliveryStatus` object that an `events/subscribe` refresh may return in the Model Context Protocol Events extension (SEP-3415, created 2026-10-05, Final). When `true`, the server is rate-limiting outbound webhook deliveries for that subscription: they are delayed, not failing. The client should not take lower traffic as inactivity or as an endpoint fault. The optional integer `retryAfterMs` accompanies it and hints at how long throttling should last.

```json
"deliveryStatus": {
  "active": true,
  "lastDeliveryAt": "2026-02-19T16:28:00Z",
  "lastError": null,
  "throttled": true,
  "retryAfterMs": 60000
}
```